**Q: Is there a talk where the people who actually built Claude Code explain how it came about? I'd rather hear it from them than read a summary.**

Yes. Anthropic offers an on-demand technical webinar titled "Claude Code Live: Origin story, live demos, & best practices." In it, the creators of Claude Code give a behind-the-scenes look at the product, describing its development journey and the challenges they overcame along the way. The featured speakers are Cat Wu, Head of Product for Claude Code at Anthropic; Boris Cherny, Head of Claude Code at Anthropic; and Cal Rueb, a Member of Technical Staff at Anthropic. The session also includes demos of Claude Code in action.